`stream.startShareScreen` is the Zoom Video SDK for Web method that begins sending the local screen to others. It is called on the media stream, which an app obtains from the client with `client.getMediaStream()`. Its argument is a canvas or video element, and that element is where the share preview is rendered. The call is awaited.

```javascript
const stream = client.getMediaStream();
const shareCanvas = document.getElementById('share-canvas');
await stream.startShareScreen(shareCanvas);
```